**Extra checks for flags, migrations and breaking changes**

A breaking API change calls for steps to notify the API's consumers, a database migration calls for checks specific to migrations, and a team that uses feature flags needs steps to verify those flags. A user gets these additions by describing the deploy in plain words, and the pre-deployment checklist is extended to match. This customization is written into the `/deploy-checklist` skill, which Anthropic includes in the Engineering plugin of its knowledge-work-plugins GitHub repository.